To stay within context, a circuit-board design reviewer on Claude Fable 5.2 summarizes the older part of each session and resends the last few exchanges word for word, reasoning included. After each summary, that reasoning is rejected.

This shape is keep-tail compaction. Under preserved thinking on the Claude API, a `thinking` block is valid only against the messages that preceded it, and the summary has replaced them. Keep-tail compaction, like background compaction, has no natural append-only form (one that changes nothing already sent) unless the product uses the `compact-2026-09-04` beta for on-demand compaction. The Compaction and preserved thinking page names its models and platforms, so availability is checked first, and the beta form is then measured as one more scheme. Without the beta, the team measures the cost, explicitly sets `prefix_mismatch_behavior` to `"error"` or `"drop_block"`, and logs `input_transformations` or the 400s.